**Q: I'm writing an MCP client. When a tool call fails, do I show the error to the LLM or handle it quietly myself?**

Check which kind of failure it is, since the Model Context Protocol (MCP) specification 2026-07-28 sets a different expectation for each.

Tool execution errors arrive as tool results marked `isError: true` and cover API failures, input validation errors and business logic errors. Clients SHOULD provide these to the language model so that it can self-correct.

Protocol errors arrive as standard JSON-RPC errors and cover unknown tools, malformed requests and server errors. Clients MAY provide these to the model too, so forwarding them is your choice, but they are less likely to result in successful recovery.